A storage account and a container, a bucket alone, or a bucket and a Region: those are the details that locate the `azure`, `gcs`, and `s3` file stores for the Files API on a self-hosted Claude Managed Agents server. Each of these stores requires `store.backend: postgres`. Nothing is filled in by default except the Region, which comes from `AWS_REGION` and must otherwise be supplied. The keys, in order, are `files.store.azure.account` and `files.store.azure.container`, then `files.store.gcs.bucket`, then `files.store.s3.bucket` and `files.store.s3.region`.